**Timeline: who knows what while a slow server is diagnosed**

An application offers Claude the bash tool (`bash_20250124`) over the Messages API to investigate a sluggish machine. Claude names commands in `tool_use` blocks, and the application runs them. This illustrative sequence tracks when information reaches each side.

**Request 1.** The user's complaint goes out. The response has `stop_reason: "tool_use"` and asks for `df -h && free -m`, the usual check of disk and memory.

**Between requests.** The application runs the command and sees the output at once. Claude sees none of it yet, because command output is not streamed to Claude.

**Request 2.** The application delivers the output:

```json
{
  "role": "user",
  "content": [
    {
      "type": "tool_result",
      "tool_use_id": "toolu_01A09q90qw90lq917835lq9",
      "content": "(output of df -h && free -m)"
    }
  ]
}
```

This is the first moment the figures are available to Claude. Its next command is `ps aux | grep python`, which lists Python processes.

**Request 3.** The process list arrives the same way. A diagnostic script sits outside the search path, so the next command is `export PATH=$PATH:/new/path && echo $PATH`.

**Request 4 and later.** The extended `PATH` survives only if the application has kept the same bash process running. Session state is client-side, and maintaining it between turns is the application's duty.

**If the code execution tool is also enabled.** That tool runs in Anthropic's sandboxed container, a second environment. The exported `PATH` and any files from the local session do not exist there, since state is not shared, and the prompt should make clear to Claude which environment is which.